`sc-content-decay-portfolio`, a skill in the Search Console Skills plugin from Automations.app, builds a queue for content that was previously strong. The Claude marketplace listing calls it a "refresh, maintain or investigate queue", naming the three courses of action. Two inputs are listed for the skill: longitudinal Search Console evidence, meaning evidence followed over time, and editorial context.